**Q: What does a thorough HD capability check look like in the Zoom Video SDK for Web?**

The Video SDK Web reference in the partner-built Zoom plugin lays out four steps. First, check that `SharedArrayBuffer` exists, since HD requires it. Second, call `ZoomVideo.checkSystemRequirements()`, whose `.video` property gives video compatibility. Third, call `ZoomVideo.checkFeatureRequirements()`. Fourth, after joining the session, get the media stream and query five capabilities: HD support, maximum quality, maximum renderable videos, multiple-video support and virtual background support.

```javascript
async function checkHDCapability(client) {
  const sabAvailable = typeof SharedArrayBuffer === 'function';
  const compatibility = ZoomVideo.checkSystemRequirements();
  const features = ZoomVideo.checkFeatureRequirements();

  // After joining
  const stream = client.getMediaStream();

  return {
    sharedArrayBuffer: sabAvailable,
    videoCompatible: compatibility.video,
    hdSupported: stream.isSupportHDVideo(),
    maxQuality: stream.getVideoMaxQuality(),
    maxRenderable: stream.getMaxRenderableVideos(),
    multipleVideos: stream.isSupportMultipleVideos(),
    virtualBackground: stream.isSupportVirtualBackground()
  };
}
```